**Which marker ended the output?**

Ravi generates quiz questions for a training company. He has set two custom markers that end generation, one for the end of a single question and one for the end of a whole quiz. His code needs to know which of them fired, and so far it guesses from the length of the text.

The Claude Messages API reports this in two response fields. `stop_reason: "stop_sequence"` means the model generated one of the request's custom `stop_sequences`. The separate `stop_sequence` field, a string or null, then holds the sequence that was generated.

```json
{"stop_reason": "stop_sequence", "stop_sequence": "END_QUIZ"}
```

Ravi checks `stop_reason` first and then compares `stop_sequence` with his two markers. The field is a non-null string if one of his custom sequences was generated. Because it can be null in other responses, his code should allow for that.